**Can my tool result include a short note next to tool_reference blocks?**

*My tool returns `tool_reference` blocks, and I added a sentence of explanation in the same `tool_result`. The Claude Messages API answers with a 400. Why?*

A tool result can't carry text, an image, or a document alongside `tool_reference` blocks. That mix returns the 400 `invalid_request_error` containing `cannot be mixed with other content`. Strip the other blocks so that the result's `content` has nothing but the `tool_reference` blocks.

With async tools, the message differs. If the result is a running result (`status: "running"`) or a late result (one that follows an earlier result of the same call), the request returns "a `tool_result` that holds a `tool_reference` block" instead.